Gwen's astronomy Q&A site picks how much Claude may reason from the length of each visitor's message, so short questions get a small allowance and long ones get a large one. Her Claude API bill shows that the conversation history is rarely read from the prompt cache.

The allowance is `budget_tokens`, the fixed thinking budget of extended thinking (thinking type `"enabled"`, now deprecated). Any change to that number between requests, up or down, makes cached messages miss. Cached tools and system prompts can miss too, so her star-catalog tool definitions aren't safe either.

The fix is to pick one `budget_tokens` value when a conversation begins and send that same value on every later request in it. If she changes it partway through, she should expect the cached messages to miss on that request.